On his first day in a sales job, a new rep opens a dozen unfamiliar applications and realizes he will spend weeks working out how they fit together.

That used to be the pattern at Anthropic: before its internal Sales plugin for Claude Cowork existed, every new hire spent weeks figuring out their own workflow. Anthropic's June 5, 2026 article on Jared Sires, who builds the plugin's tools with Claude Code, describes what changed. A new hire can install the plugin on day one and have 20-plus skills already wired into the tools the team uses: Salesforce, Intercom, Gong, Google Calendar, Gmail, Google Drive and BigQuery. The plugin bundles skills with MCP connectors and installs in minutes.